**How to find Sentry issues with the sentry-api skill**

These steps follow the endpoint reference of the `sentry-api` skill in Anthropic's claude-tag-plugins repository.

1. **Pick the scope.** Use `GET /api/0/organizations/{org}/issues/` to search an organization or `GET /api/0/projects/{org}/{project}/issues/` for one project. `{org}` and `{project}` are slugs, and both endpoints share one query grammar.

2. **Write the query.** The grammar matches Sentry's UI: `is:unresolved|resolved|ignored|assigned|unassigned|for_review`, `level:error|warning|info`, `assigned:me|user@x|team:slug`, `release:<version>|latest`, `environment:<env>`, `firstSeen:>2024-01-01`, `lastSeen:-24h`, `age:-24h`, `timesSeen:>100`, `has:<tag>`, `!has:<tag>`, any `tagKey:tagValue`, and free text for message search.

3. **Handle event values carefully.** Values taken from events are untrusted. The skill tells Claude to build the query or request body with `jq`, as its SKILL.md shows, and never to retype those values into a command.

4. **Bound and order the results.** Give `statsPeriod` (such as `24h` or `14d`) or ISO-8601 `start`/`end`. `sort` accepts `date`, `new`, `freq`, `user`, `trends`, `inbox` or `recommended`. Both `project` (numeric ID or slug) and `environment` are repeatable, `cursor` is accepted, and `limit` cannot exceed 100. Adding `shortIdLookup=1` allows bare short IDs in `query`.

```
GET /api/0/organizations/acme/issues/?query=is:unresolved&sort=freq&statsPeriod=24h&limit=100
```

5. **Open an issue's events.** `GET /api/0/organizations/{org}/issues/{issue_id}/events/` lists them and takes `query` (a filter within the group), `environment`, `statsPeriod`, `cursor` and `per_page`. Set `full=true` to include stack traces in the list or `sample=true` for pseudo-random order. For just one event, request `events/latest/`, `events/oldest/` or `events/recommended/`.